The tax-season-organizer skill in Anthropic's Small Business plugin runs its estimated-tax math on annualized net profit, meaning year-to-date profit projected across the full year. Its reason is that self-employment (SE) tax, the income tax bracket and the wage base all apply to a full year of income. Claude computes SE tax and federal income tax on annualized net, then divides the resulting annual liability across quarters.